Profile, meals, Alma Score, goals and weight history are the subjects named by the five tools that come with a nutrition integration in the Claude marketplace. Those tools are `get_user_profile`, `get_meal_data`, `get_alma_score_data`, `get_goals` and `get_weight_history`, and they appear under the Tools heading of the listing for Alma, an AI nutrition coach.